**A refusal right at the compaction trigger**

Q: A long message thread returned `stop_reason: "refusal"`, so my usual thread refusal handler ran. Later I noticed a `compaction` block with `content: null` in that response. What happened?

A: Safeguards blocked the summary. With threshold compaction (beta) on a Claude API message thread, the API halts at the trigger whether or not it writes a summary. When it writes none, `content` is `null` and `stop_reason` is `"compaction"`, or `"refusal"` in your case. Nothing from that request was stored, so the ordinary after-a-refusal handling for threads doesn't apply.

Search for the block before you branch on `stop_reason`, as in this Python check:

```python
block = next((b for b in response.content if b.type == "compaction"), None)
no_summary = block is not None and block.content is None
```